When a design is ready to become software, there is no need to take a screenshot and have Claude Code rebuild it from the picture. Claude Code can pick up the work already done in Claude Design and carry it into the codebase. To make that happen, the user opens the menu beneath the design's name and selects "Hand off to Claude Code."